Nobody outside a task should be able to find its identifier by guessing or by enumeration. The Tasks extension of the Model Context Protocol (MCP) makes this mandatory, since servers MUST put enough entropy into each identifier to defeat both approaches by a third party. The rule matters because a server MAY treat the identifier as a bearer token for state that it stores. SEP-2663, created on 2026-04-27, lists this security requirement as task ID unguessability.